**What Anthropic headers does the Bedrock memory version call take?**

*I'm new to this and wiring up a request to read a memory version on Amazon Bedrock. Are there version or beta headers I'm supposed to send, and what values do they get?*

Retrieve a Memory Version, a beta Claude API endpoint on Amazon Bedrock, accepts two Anthropic headers, and both are marked optional. `anthropic-version` is a string. `anthropic-beta` is an array of `AnthropicBeta` values. The documented curl example sends both:

```bash
-H 'anthropic-version: 2026-10-21' \
-H 'anthropic-beta: managed-agents-2026-04-01'
```

These headers are separate from authentication. The same example also signs the request with AWS SigV4 credentials and passes the session token in an `x-amz-security-token` header.